Kofi wrote a small script that spots the beginning of each Claude Code conversation by looking for an event numbered zero. It misses many. A colleague who runs `/clear` several times a day produces conversations whose first event has a number in the hundreds.

The number is `event.sequence`, an attribute on Claude Code's OpenTelemetry events. It is a 0-based counter for ordering events, and it is counted per Claude Code process rather than per session. It starts at 0 each time a process starts and counts up for that process's whole life.

Running `/clear` assigns a new `session.id`, but the process stays the same, so `event.sequence` simply keeps counting. Kofi should read a value of 0 as a process start, and tell sessions apart by `session.id` instead of expecting the counter to reset.